A running-coach app has two data questions for its agent on a self-hosted Claude Managed Agents server. How does a week's workout log get in and a training plan get out? And how does the agent recall a runner's knee trouble next month, in a different session?

For the first, there are two paths. Data reaches a session and leaves it through the sandbox's working directory or through the Files API. The log goes in, and the plan comes out, by one of those.

The second calls for agent memory, which keeps memory across sessions. This team runs its own workers, the processes that execute the agent's built-in tools such as `bash`. Workers that you run yourself need a writable `/mnt/memory` directory for memory, so the team provides one in its worker setup.